An owner who sends email through Mailchimp, Gmail, M365 or HubSpot Marketing Email receives campaign emails as text to copy, arranged by send date, each with its approved subject, preheader and body. Nothing from an email row is staged anywhere; only the social posts go into HubSpot. This split between staged social posts and handed-off emails defines Stage 5 of canva-creator, a skill in the small-business plugin by Anthropic.